**Rating pull requests low, medium, or high risk**

A team wants changes to sign-in, billing, or a data migration rated high, user-visible behavior changes rated medium, and everything else rated low, with the higher rating chosen whenever two fit. In the Claude Approvals public beta for Team and Enterprise organizations, this definition expresses that scale as an ordinal output ordered from least to most:

```yaml
version: 1
description: "How risky is this change to ship?"
model: opus
prompt: |
  Rate how risky this change is to ship.
  high: it touches sign-in, billing or a data migration.
  medium: it changes behavior a user can see.
  low: anything else.
  When two ratings fit, pick the higher.
outputs:
  risk: { type: ordinal, values: [low, medium, high] }
```

Saved as `.claude/classifiers/change_risk/def.yml`, it becomes the classifier `change_risk`.